**The two forms of the `fallbacks` field**

`fallbacks` is the request field that controls server-side fallback, the beta Claude Messages API feature that reruns a refused request on another model. It takes either a string or a list.

```python
fallbacks="default"
fallbacks=[{"model": "claude-opus-5"}, {"model": "claude-opus-4-8"}]
```

In these Python lines, `"default"` selects the model that Anthropic recommends for the refusal's category, and a category without a recommendation stays refused. The list holds up to three entries, tried in order until one answers, and each has to be among the requested model's permitted fallback models. Both forms need the `server-side-fallback-2026-07-01` beta.